**Effort levels differ between Opus 5.5 and Opus 5.6**

Effort, set with `output_config.effort`, governs how much a Claude model thinks, but a given level does not yield the same amount of thinking on Claude Opus 5.6 as on Claude Opus 5.5. After switching models, try several levels on your own tasks, with `low` among them. Compare the results on three measures: quality, tokens, and cost per task.